**Troubleshooting: Claude Messages API token counts that look too high**

**Symptom: Claude returned an empty string, yet `usage.output_tokens` is above zero.**
This is expected. Requests are transformed into a model-suitable format, and the model's output passes through a parsing stage before it becomes a response. The counts in `usage` therefore don't line up exactly with what is visible. Anthropic's API uses token counts for both billing and rate limits.

**Symptom: the thinking text is short, but `thinking_tokens` is large.**
`usage.output_tokens_details.thinking_tokens` measures the raw internal reasoning that the model generated, thinking-block delimiter tokens included. The response body may hold a summarized version that is shorter. The figure can also deviate from the model's exact generation count by a small number of tokens. On a streamed response, check the client too: every `thinking_delta` carries only an increment of text, and the full `thinking` value comes from concatenating successive increments. A client that overwrites its buffer keeps the last fragment alone.

**Symptom: a report shows more output than `output_tokens` does.**
Look for code that adds `thinking_tokens` to `output_tokens`. Thinking tokens are part of the output total, and `thinking_tokens` is always less than or equal to `output_tokens`. The useful operation is subtraction: `output_tokens - thinking_tokens` approximates the non-reasoning output.

**Symptom: totals computed from a stream are inflated.**
The `usage` object on `message_delta` events is cumulative for `output_tokens`, `input_tokens`, `cache_creation_input_tokens` and `cache_read_input_tokens`. Keep the newest values rather than summing them. The three input counts can be null, as can `output_tokens_details` and `server_tool_use` in the same object.